**Q: Our project channel is open to two Slack workspaces in the same Claude organization, and we really need Claude Tag to use the project's repos and connectors rather than the company-wide defaults. What are our options?**

You have two. The first is to work in a Slack channel that belongs to a single workspace. There, Claude Tag handles requests with that channel's own configuration, including its repositories, connectors, and instructions, and the "This channel is open to more than one Slack workspace" notice doesn't appear. The second is to keep the shared channel and add what it needs on the **Slack** page at `claude.ai/admin-settings/claude-tag`. Access and settings on that page apply in every workspace.